**Q: I run Google Workspace for our company, and people are asking to connect Claude to their Google apps. Is there anything for me to set up, and where are the instructions?**

There are setup steps written for a Google Workspace admin. You'll find them in the Claude support article "Use Google Workspace connectors" at https://support.claude.com/en/articles/10166901-use-google-workspace-connectors. Connectors link Claude to outside services, and the same article covers editing Google Docs, Sheets, and Slides live.

For Gmail, there is also a requirement on the Claude side. On Claude Team and Enterprise plans, the Gmail connector doesn't appear in a member's connector list until an Owner or Primary Owner enables it for the organization.